**What happens if one agent messages an ID that doesn't exist? I'm using the hub from the Claude Cookbook's async multi-agent orchestration recipe in Python, and I assumed it would throw.**

It doesn't throw. The shared message hub's `post` method skips unregistered recipients. For each registered one, it appends the message to the inbox, sets that recipient's event, and includes the ID in the list it returns:

```python
def post(self, sender: str, recipients: list[str], content: str) -> list[str]:
    delivered = []
    for rid in recipients:
        if rid in self.status:
            self.inbox[rid].append({"from": sender, "content": content})
            self.event[rid].set()
            delivered.append(rid)
    return delivered
```

The sending agent still finds out. The agent loop compares requested IDs with delivered IDs, and the `send_message` tool result reads `delivered to [...]; unknown: [...]` when some recipients weren't registered.